**Q: We have a Priority Tier commitment with Anthropic. I thought US-only inference just raised the bill, but could it use up committed capacity faster too?**

Yes, it affects capacity as well as price. Under a Priority Tier commitment, each token consumed with `inference_geo: "us"` draws down 1.1 tokens from your committed TPM (tokens per minute). For example, the multiplier turns a drawdown of 100,000 tokens into 110,000.

The `inference_geo: "us"` setting, supported on Claude 4.6 and later models, keeps inference on US-based infrastructure and is priced at 1.1x the standard rate. Applying that multiplier to Priority Tier burndown, the rate at which usage counts against your commitment, is consistent with how other pricing multipliers, such as prompt caching, are handled.